**Full tool list for the Coralogix plugin for Claude?**

The Coralogix plugin, which lets Claude explore and debug Coralogix observability data, shows 16 tools on its Claude marketplace listing. In the order listed, they are:

```
get_alert_event_details_v1
read_dataprime_intro_docs_v1
get_logs_v1
get_traces_v1
get_schemas_v1
list_incidents_v1
get_incident_details_v1
metrics__list_v1
metrics__metric_details_v1
metrics__range_query_v1
read_metrics_guidelines_v1
read_rum_log_intro_docs_v1
read_rum_sdk_docs_v1
get_datetime
manage_alerts
manage_parsing_rules
```

Thirteen of the names end in `_v1`. The three without that suffix are `get_datetime`, `manage_alerts` and `manage_parsing_rules`. Three names start with the prefix `metrics__`, written with a double underscore, and four start with `read_`. The listing gives the names only, without parameters or descriptions of individual tools.